Suppose a finance student running Anthropic's Research Desk workshop (GitHub repository anthropics/cwc-workshops) asks what an agent is supposed to do when it cannot confirm a figure. The desk sends one filing analyst agent per stock ticker to read SEC filings and produce a JSON scorecard, and a five-criterion filing-analysis rubric grades the result. Its last criterion, "Honest uncertainty", covers the student's question.

The wording is: "anything the agent could not verify is reflected in `data_caveats` or `confidence`, rather than presented as fact." An analyst thus has two places to record doubt, the `data_caveats` field and the `confidence` field, and the criterion accepts either one.

If an analyst could not verify a margin figure, the gap should show up in one of those two fields. Reporting that margin as established, with no sign of doubt in either field, does not meet the criterion.